`ant beta:agents update --agent-id ... --version N` changes a Claude Managed Agents agent from the command line, and `ant beta:agents create <<'YAML'` creates one from YAML on stdin. Together they cover one-off provisioning in Anthropic's `ant` CLI, bypassing `ant apply`. The trade-off concerns IDs: `ant apply` records them in `claude-lock.json`, whereas on this route you must keep track of them yourself.